**Decision guide: which field or stream answers your question about a workflow run's threads**

A workflow run in Claude Managed Agents (beta) executes a program that an agent wrote to run many agents. The server creates a session thread for each agent as the workflow needs it. The session's own event stream, called the primary stream, shows part of what those threads do.

| You want to | Use |
| --- | --- |
| Know which run a thread belongs to | `workflow_run_id`, on the thread and on its `session.thread_created` event |
| Filter out threads that belong to no run | The same field, which is `null` for them and their `session.thread_created` events |
| Tell two threads of a run apart | `session_thread_id`, because `agent_name` can repeat within a run |
| Show how far the run has come | The run's phase events |
| See threads appear, run, idle, and terminate | The primary stream |
| Read a thread's messages | That thread's own stream |
| Answer a thread's tool call | The primary stream |
| Stop the threads | A request to the agent to stop the run |

Four thread events reach the primary stream: `session.thread_created`, `session.thread_status_running`, `session.thread_status_idle`, and `session.thread_status_terminated`. If you rely on webhooks, the server sends a run thread's webhooks as it does for any child thread. Listing, reading, and streaming also work as they do for other child threads.

To learn which agent a thread runs, check its `agent` field. An `id` and a `version` appear for an agent from the `predefined_agents` list of `workflows` in `multiagent`, and for a subagent that you listed. A `type` of `inline`, with no `id` or `version`, marks an agent that the workflow defined.

One question has no answer in the API: no event or field reports which phase a thread works in.